**sec-default at `tool.describe`, `command.describe`, `agent.offer`, `agent.spawn` and `agent.report`**

At these five events, Claude Code's sec-default mod decides by the subject's pinned `e.provider.tier`. When that tier is `prepend` or `append`, as it is for a policy-installed plugin, the managed folder or a policy MCP server, the event continues past the user tier, where a person's installed plugins sit:

```
next.to(e, "append")
```

A subject provided by `user`, `builtin` or `core` simply passes with `next(e)`. As a result, a person's plugin neither rewrites nor consumes the report of an organization's agent, or of a fork of the organization's skill or command.